**Q: A colleague keeps mentioning ipSAE for ranking binder designs, and I've never used it. What is it, and is it any better than interface PAE?**

ipSAE is an interface-restricted pTM score computed from the PAE (predicted aligned error) matrix, and higher values are better. The thresholds reference of Anthropic's binder-gauntlet skill cites Dunbrack (bioRxiv 2025) and Overath et al. (bioRxiv 2025) for it, and reports that across 3,766 lab-tested designs, AF3 ipSAE_min gave 1.4× the average precision of ipAE. Two caveats come with that figure: ipSAE is best combined with physics descriptors, and its performance varies by target. The reference gives no numeric cutoff for ipSAE, so report the value and compare it with your controls.